**Business Associate Agreement and the Claude Science desktop app**

Anthropic's Business Associate Agreement doesn't cover the Claude Science desktop app, and coverage under it isn't available for the app. The practical rule that follows is to keep protected health information out of Claude Science. The standalone desktop app closed on December 16, 2026 (January 8, 2027 for Enterprise), and Claude Science is now in Claude.